**Scoring a summary instead of skimming it**

Mei reads her agent's conversation summaries by eye and can't tell whether they keep enough. They come from compaction on the Claude API (`compact_20260112`, beta flag `compact-2026-01-12`), which replaces older turns with a model-generated summary.

The Claude Cookbook (March 20, 2026) offers a simple Python test. Each probe is a `(question, answer_key, expected_survive)` tuple, and the list mixes high-level facts with obscure specifics. Here `summary_text` holds the compaction summary:

```python
COMPACTION_PROBES = [
    ("Shortest-lived vertebrate used in aging research?", "killifish", True),
    ("Table A7 clock ratio under DR, liver tissue?", "0.72", False),
]

results = []
for question, answer_key, expected_survive in COMPACTION_PROBES:
    survived = answer_key.lower() in summary_text.lower()
    results.append((question, answer_key, expected_survive, survived))

hl_survived = sum(1 for _, _, e, s in results if e and s)
ob_survived = sum(1 for _, _, e, s in results if not e and s)
```

Mei writes probes from her own documents and counts the survivors per group. With six probes, the Cookbook run scored 3/3 high-level and 0/3 obscure.